# Briefing: Integration Testing for Claude Code Slash Commands

**What it is.** Integration Testing is Level 7 in the testing-strategies reference that ships with the command-development skill of the plugin-dev plugin (anthropics/claude-plugins-official). It has four targets: commands working with other plugin components, commands interacting correctly with each other, state management working across invocations, and workflow commands executing in sequence. Three sample scenarios show how to test them.

**Scenario 1, Command + Hook.** A command triggers a PreToolUse hook that validates the operation. The tester invokes the command, `/risky-operation` in the example, and verifies that the hook executes and validates before the command completes.

**Scenario 2, Command Sequence.** A multi-command workflow shares a state file. The first command should create the file, the second should read it and execute its step, and the last should clean it up.

```bash
# Setup: Multi-command workflow
> /workflow-init
# Verify: State file created

> /workflow-step2
# Verify: State file read, step 2 executes

> /workflow-complete
# Verify: State file cleaned up
```

**Scenario 3, Command + MCP.** A command uses tools provided by an MCP server, and the test verifies that the server is accessible. Three checks follow the invocation. The server should start, a check that applies if it is a stdio server. The tool calls should succeed, and their results should be included in the output.

```bash
> /mcp-command
# Verify:
# 1. MCP server starts (if stdio)
# 2. Tool calls succeed
# 3. Results included in output
```